**When the preserved-thinking check rejects a replay with a 400, does the probe save the API's message verbatim in its JSON?**

It doesn't. On models with preserved thinking, such as Claude Fable 5.1, the Claude API's conversation check can fail a request with a 400 in `error` mode when content before a `thinking` block was edited. For those 400s, `drop_block_probe.py --json` stores a reconstruction of the error's fixed form, made of the block path, the fixed clause and the first-changed-message diagnostic. The server's own line is never written to the file. Treat the stored text as a rebuilt summary of where the check failed, and don't quote it as the literal API response.